The Web Campaign SDK Runtime is one of the four runtimes in the Contact Center web reference of the Zoom plugin, a partner-built Claude plugin. Its lifecycle, as that reference lays it out, has four steps. The script is loaded with an API key, the code waits for the `zoomCampaignSdk:ready` event, it calls SDK methods, and it subscribes to or unsubscribes from SDK events.